**Starting a Specification Enhancement Proposal for MCP**

A Specification Enhancement Proposal (SEP) for the Model Context Protocol (MCP) should begin with groundwork before it is submitted. The author first identifies which priority area of the MCP roadmap the idea belongs to. Next, the author raises it with the relevant Working Group, and then brings that group's support along with the proposal. SEPs that have a Working Group behind them and a clear line to the roadmap move fastest. The SEP guidelines describe the full process.